`content_block_delta` and `message_delta` are the only two event types with "delta" in their names in a Claude Messages API stream, and their payloads are not alike. A `content_block_delta` holds an incremental update to content, such as the next fragment of text in a block. A `message_delta` holds updates at the level of the message: the `stop_reason`, which says why the response ended, and usage. In the TypeScript SDK, `event.type` tells a handler which of the two it has received.